Email copy reaches the business owner as text to paste into their own sending tool, and nothing more. The approved subject, preheader and body appear inline, organized by send date. No staging takes place on either the HubSpot or the CSV path, no offer to send is made, and no Canva design is built for the email. That is the whole email handoff prescribed for Claude by the social-content-engine skill in Anthropic's Small Business plugin.